**Q: Am I right that accessibility testing for our retail AI chatbot belongs in the pilot rather than at the end?**

A: You are. Anthropic's Enterprise AI Transformation Guide for Retail says to include accessibility testing in the AI pilot phase, not as an afterthought. The recommendation falls under its accessibility requirements, which it frames as ADA/WCAG compliance. According to the guide, AI chatbots, product recommendation interfaces and voice assistants must work with screen readers, support keyboard navigation and meet accessibility standards. The requirement therefore reaches beyond the chatbot to recommendation interfaces and voice assistants. Accessibility is one of four areas the guide says a retail AI governance framework should address, along with customer data privacy, brand safety and advertising standards.